**I assume Claude Security has to scan the whole repo, and someone has to start it by hand each time?**

Neither assumption holds. A scan in Anthropic's Claude Security can be scoped to a specific directory, so you can point it at one part of a codebase. You can also configure scheduled scans that recur. Anthropic describes these as giving ongoing coverage without manual kickoffs, meaning nobody has to start each run. A team that cares most about one directory can limit a scan to it, and a team that wants continuing coverage can set up a schedule.